# Interview questions for a platform engineer: Claude permissions on Google Cloud

These questions test knowledge of Google Cloud IAM for Claude Models on Google Cloud (Anthropic managed), where each API route needs one permission and three predefined roles (Viewer, User, Admin) bundle them.

**A colleague asks how to delete an agent. What do you say?**
Deletion isn't possible for agents. The option is archiving with `POST /v1/agents/{agent_id}/archive`, which needs `agents.archive`. A strong candidate adds that `roles/claude.user` and `roles/claude.admin` include it and `roles/claude.viewer` doesn't.

**Which permission is checked when one credential is deleted from a vault?**
The answer is `vaults.update`, and `vaults.delete` is the common wrong guess. `vaults.update` authorizes `POST /v1/vaults/{vault_id}`, `POST /v1/vaults/{vault_id}/credentials`, and both `POST` and `DELETE` on `/v1/vaults/{vault_id}/credentials/{credential_id}`. Archiving a credential uses `vaults.archive` instead.

**Does `sessions.update` archive a thread?**
No. `POST /v1/sessions/{session_id}/threads/{thread_id}/archive` requires `sessions.archive`, which also authorizes `POST /v1/sessions/{session_id}/archive` for the whole session. Viewer can call neither route.

**Which predefined role should a self-hosted sandbox worker receive?**
`roles/claude.user` or `roles/claude.admin`, since each contains everything the worker needs. The candidate should name `environments.processWork` for polling, acknowledging, sending heartbeats, stopping and updating work items. A complete answer notes that running a session takes further permissions, such as `sessions.get` for reading the session and its events, `sessions.update` for tool results and `skills.get` for fetching the agent's skills.